**Analytics Agent: a number with its working shown**

Analytics Agent is a plugin listed in the Claude marketplace. A person asks it a question about their data in plain English, and the answer has three parts: the number, how that number is calculated, and what it is based on.

The calculation comes from the team's own practice where the plugin can find it. Analytics Agent looks for the rule that the user's team already uses, meaning the existing way the team works out a given figure. It searches three kinds of material for that rule: dashboards, models and SQL files. A fourth kind, past queries, is treated differently, because Analytics Agent looks through them only if the user agrees.

The plugin includes a skill named `ask`. The listing describes its job in one sentence: "Get a number from data and show how it was calculated, as a card." A card is the form in which the result and its calculation are presented together. The skill is intended for questions that need a number from a warehouse, a database, a CSV file or a SQLite file. The listing names the typical cases as totals, rates, trends, and the question "how do we calculate this?".

That last case ties the two features together. A question about how a team calculates something is a request for the rule itself, and the rule is what Analytics Agent searches for in the team's dashboards, models and SQL files.